**AWS IAM (SigV4) and AWS Console API keys for self-hosted workers**

AWS IAM (SigV4) is one of two ways a self-hosted sandbox worker authenticates when Claude Managed Agents (beta) is used through Claude Platform on AWS. The other is an API key generated in the AWS Console. The worker is the process on your own infrastructure that claims queued sessions and runs the agent's tool calls. Environment keys from the Claude Console are not an option on this platform.